# The Event Types of a Managed Agents Session on Amazon Bedrock

A Managed Agents session on Amazon Bedrock keeps its history as a list of events. The beta List Events endpoint, `GET /anthropic/v1/sessions/{session_id}/events`, reads that history for the session named in the `session_id` path parameter. Its response contains a `data` array sorted by each event's `processed_at` timestamp. Every event has a `type`, and the prefix of that value places it in a family.

**User and system events.** Seven types start with `user.`: `user.message`, `user.interrupt`, `user.tool_confirmation`, `user.custom_tool_result`, `user.define_outcome`, `user.tool_result` and `user.mcp_elicitation_response`. One type, `system.message`, has the `system.` prefix.

**Agent events.** Eleven types start with `agent.`. Two of them are `agent.message` and `agent.thinking`. Tool activity is covered by `agent.tool_use`, `agent.tool_result`, `agent.custom_tool_use`, `agent.mcp_tool_use`, `agent.mcp_tool_result` and `agent.mcp_elicitation`. The last three concern threads: `agent.thread_message_received`, `agent.thread_message_sent` and `agent.thread_context_compacted`.

**Session events.** Four general types are `session.error`, `session.updated`, `session.usage` and `session.thread_created`. The session's status is reported through `session.status_running`, `session.status_idle`, `session.status_rescheduled` and `session.status_terminated`. The same four statuses exist for individual threads as `session.thread_status_running`, `session.thread_status_idle`, `session.thread_status_rescheduled` and `session.thread_status_terminated`.

**Span events.** Five types start with `span.`. A pair marks model requests: `span.model_request_start` and `span.model_request_end`. A trio belongs to outcome evaluation: `span.outcome_evaluation_start`, `span.outcome_evaluation_ongoing` and `span.outcome_evaluation_end`. Those three names are in the list of types even though Amazon Bedrock does not support outcomes.